**Tracing when an OAuth app gained or lost a client secret**

An OAuth app becomes able to authenticate with a client secret once that secret is created, and loses that ability when the secret is revoked. Claude's Compliance API logs the first moment as `platform_oauth_app_client_secret_created` and the second as `platform_oauth_app_client_secret_revoked` in the feed at `GET /v1/compliance/activities`. Changes to the app as a whole are separate events: creation appears as `platform_oauth_app_created`, edits as `platform_oauth_app_updated`, and revocation of the app itself as `platform_oauth_app_revoked`.